One Claude API call in a C# application sometimes needs different settings from the rest, for instance a 42-second timeout. The application can apply that change temporarily, keep using the same connection and thread pools, and leave its original client untouched. The Anthropic C# SDK provides this through `WithOptions`, which is available on every client, such as `AnthropicClient`, and on every service.